`/cd` moves a Claude Code session to another directory. After the move, Claude Code reads both project settings files from the new directory: the shared `.claude/settings.json` and the personal `.claude/settings.local.json`. The local file is placed by the usual rules, so it is generally found at the git repository root, with exceptions such as Windows or a directory outside git. Reading these files from the directory you moved to requires Claude Code v2.1.246 or later.